**Worked example: connecting a Claude Managed Agents user to Linear with an API key**

A developer on the Claude Managed Agents beta wants an agent to use Linear's MCP server for a user named Alice. Alice already has a vault, the resource that collects her third-party credentials, and she has supplied a Linear API key.

An API key is a fixed bearer token, as is a personal access token. The matching credential type is `static_bearer`, which involves no refresh flow. In Python:

```python
bearer_credential = client.beta.vaults.credentials.create(
    vault_id=vault.id,
    display_name="Linear API key",
    auth={
        "type": "static_bearer",
        "mcp_server_url": "https://mcp.linear.app/mcp",
        "token": "lin_api_your_linear_key",
    },
)
```

The developer next inspects `bearer_credential` and finds no key in it. The `token` field is write-only, so API responses never contain it. `access_token`, `refresh_token`, `client_secret` and `secret_value` are treated as sensitive in the same way.

A session is then created that references Alice's vault by ID. When the agent connects to `https://mcp.linear.app/mcp`, the URL matches the credential's `mcp_server_url` and the token is injected without further code. Keying by server URL applies to all MCP credentials, a category that also includes `mcp_oauth` and `wag`. The other category, `environment_variable`, is keyed by a variable name.

A colleague asks whether a second backend service, holding a different API key for the same workspace, could start sessions with Alice's vault. It could, because vaults and credentials are workspace-scoped and available to any key with workspace access.

Later Alice disconnects Linear. The developer revokes access by deleting that credential. Deleting her whole vault is the other way to revoke access.